A front-end engineer wants to drive a 3D character with her hands, have it talk back, and keep everything smooth in a browser, but she is unsure which pieces fit together. Rene Hangstrup Møller's Virtual Puppet Theater, a prize winner at the Built with Opus 4.7 Claude Code hackathon, shows one working combination. The app is based on Bun, Vite and TypeScript. MediaPipe hand tracking runs in WASM, and Three.js renders the puppet stage in 3D at 60 fps. A small WebSocket server connects to Claude Opus 4.7 through the Anthropic SDK, which drives the AI puppet's dialogue and generates 3D props on the fly. Voice input goes through the Web Speech API. Voice output comes from ElevenLabs, with browser speech synthesis as a fallback.